A parent organization is the container that a company with Claude Enterprise normally has above its other Claude organizations. It holds linked organizations, and each of those can be either a Claude Console organization (for building with the Claude API) or a Claude Enterprise organization (for using Claude apps such as claude.ai). A parent is not required for a Claude Console organization, which can stand alone.